The Maven Bio connector for Claude enables competitive landscaping by indication, according to its Claude marketplace listing. A landscape can be grouped in three ways: by phase, by company or by mechanism. The listing also names counts and aggregations across the entity graph, the linked set of records that covers drug products, companies, clinical trials, indications, deals, financings, mechanisms and targets.